A fishing co-op's lone programmer wants Claude to enter daily catch weights into a desktop ledger. She knows Python, wants a say before actions run and would rather not write the request-and-respond cycle herself.

The feature is the computer use tool, which gives Claude screenshots and mouse and keyboard control. For `computer_toolset_20260801`, the Python and TypeScript SDKs include a computer toolset class, in beta. The SDK runs the loop and also runs the approval callback that she passes in. The remaining piece is the driver, and she can start from a partner's driver or write her own in Python or TypeScript.

If she wants a finished example to study first, a complete Docker-based reference implementation is at `github.com/anthropics/claude-quickstarts/tree/main/computer-use-demo`.